Choosing with care which tasks to automate with AI, and which ones to leave unautomated, is a mark of someone who is fluent with AI. This view comes from Claude Academy's course AI Fluency for Students, which defines AI Fluency as effective, efficient, ethical and safe use of AI and treats these thoughtful automation decisions as what being fluent means.